"Which file should I send you?" asks the engineer who just evaluated a museum's visitor Q&A assistant. The curator wants to see where Claude's answers went wrong, and the engineer is about to attach `results.jsonl`.

The better choice is `.claude/hillclimb/<flow>/report.html`, the deliverable of the claude-api skill's `/claude-api build-eval` workflow. Per-case detail lives in that report, and every row links to the transcript of its case, so the curator can go from a low score straight to the conversation behind it. `results.jsonl` holds the raw JSON and is an implementation detail.

The message that goes with the report can be just the file path and a one-line headline in the form "baseline scores X on N cases - every row links to its transcript." A long list of scores in chat makes the reader less likely to open the report, so only a case or two worth seeing first gets mentioned.